**Q: Starting from zero here: no account, nothing installed. What's the minimum setup before building on Claude Managed Agents through the Claude API?**

You need two things. The first is a Claude Console account, which you create (or sign in to, if you already have one) at https://platform.claude.com/. The second is a single way to authenticate. You can install the `ant` command-line tool and sign in with `ant auth login`, which is the recommended route for local development, or you can create an API key and set it as `ANTHROPIC_API_KEY`. Pick one option; you don't need both. Managed Agents is in beta. These steps apply to the Claude API, while Claude Platform on AWS and Claude Models on Google Cloud (Anthropic managed) have their own setup steps.